A team that writes its own download step for agent skills in a self-hosted Claude Managed Agents sandbox takes on a task that the tooling otherwise covers: setting permissions on the files. Both the `ant` CLI and the SDK make downloaded skill files executable with no extra work. They also place them in `{workdir}/skills/<name>/` ahead of the session's tool calls. In the SDK, the piece that performs this download is `AgentToolContext`, as long as it is given `client` and `session_id`.